**Q: On Amazon Bedrock, does using Managed Agents instead of plain Messages calls get me around encoding PDFs for Claude?**

No. Amazon Bedrock accepts PDFs for Claude as base64 sources only, and that condition covers Managed Agents exactly as it covers the Messages API. PDF support there spans all models, so changing the model doesn't lift the restriction either.

A base64 source carries the encoded file in the request rather than referring to it with a `file_id`. In Python, encoding a local file and building the Messages API `document` block looks like this:

```python
import base64

with open("document.pdf", "rb") as f:
    pdf_data = base64.standard_b64encode(f.read()).decode("utf-8")

document_block = {
    "type": "document",
    "source": {
        "type": "base64",
        "media_type": "application/pdf",
        "data": pdf_data,
    },
}
```

The encoded file counts toward the request payload, and the maximum request size differs by platform.